**Why refuted and unresolved items appear separately**

Refuted and unresolved items are kept in a list of their own, away from the findings proper, because only confirmed items count as findings. Confirmation comes from a second agent whose task is to disprove each candidate. Every candidate must have a recorded trace through the code, but that trace is withheld from the second agent. This is how a finding earns its place in the attack surface analysis of the Claude Security plugin for Claude Code.